**Q: Are Claude Code agent teams stable yet? I assumed they were a finished feature that's just on.**

No on both counts. Agent teams, where several Claude Code instances work together under one lead session, are experimental, and Claude Code ships with them disabled. You turn them on by setting `CLAUDE_CODE_EXPERIMENTAL_AGENT_TEAMS=1` in your settings.json or your environment. The feature also has known limitations in three areas: session resumption, task coordination, and shutdown behavior. Keep those in mind if your workflow involves picking a session back up later, depends on how teammates coordinate their tasks, or relies on the way the team shuts down.